**Block or run unmetered when the database is down**

A Claude apps gateway with spend limits has two possible behaviors while Postgres is unreachable. Out of the box it lets inference through without metering it, which is known as failing open. An operator who would rather block than run unmetered can have it fail closed. Signed-in developers then get a `429` reading `spend limit unavailable` for the rest of the outage, and replicas passing their readiness check doesn't change that. The setting that selects the blocking behavior is `enforcement.fail_closed_on_error: true`.